Priya has inherited a two-bedroom flat and can't decide whether to list it for short stays or find a long-term tenant. She has twenty browser tabs open and a spreadsheet of guessed numbers that she doesn't trust.

Claude can do the research and the analysis in one go. It looks up real market data online, such as current rental rates, occupancy trends and local regulations, and then uses file creation, its ability to build files directly, to make a multi-sheet spreadsheet model that uses those numbers in its calculations.

She describes the property and asks Claude to research her market and build a spreadsheet comparing short-term and long-term rental. When she changes any input in the model, all the formulas update automatically, so she can test different assumptions against current market figures.